**Q: Reviewing a teammate's automation that connects our platform's EFS bucket via the Admin API. What mistakes should I look for?**

Check three things against the Enterprise Frontier Safeguards (EFS) platform setup on Claude Platform:

1. **Credential.** The calls need a credential obtained as described in "Authenticate your requests". The credential used for onboarding calls is the wrong one here.
2. **Bucket registration.** The request that registers your own bucket should carry no user profile ID.
3. **Key.** A customer-managed key is optional. If the automation uses one, it should create and validate the key and then halt before the attach step. Attaching a customer-managed key is permanent.

The portion of the setup that lives in your cloud account must be done as well.